A custom role in Claude Enterprise is a permission set the organization defines, and it sets four kinds of access. Capabilities determine which features are on, such as Claude Code and Cowork. Model access determines which Claude models the group can use. Connector permissions cover which connectors the group reaches and whether it can write through them. Admin permissions, for a custom admin role, list the admin actions it may perform. Each can differ from the organization-wide default, and they take effect only for members on a custom role.